`bedrock-runtime` is the Amazon Bedrock endpoint behind the `InvokeModel` and `Converse` APIs, and it is the endpoint that the Claude Sonnet 5.6 ID `global.anthropic.claude-sonnet-5-6` is meant for. It is also the fallback for applications that call `bedrock-mantle`, another Bedrock endpoint, when the supported models of `bedrock-mantle` don't include Claude Sonnet 5.6. Before changing endpoints, verify that the features the application depends on, token counting for example, are supported.